`.claude/skills/tools/code-review/SKILL.md` is a path that Claude Managed Agents (beta) won't discover when a session mounting the GitHub repository starts. The extra `tools` category folder puts the skill more than one directory level below `.claude/skills`, and discovery accepts a skill directory exactly one level deep at the repository root. Removing the category folder makes the same skill visible to the scan.

```
.claude/skills/tools/code-review/SKILL.md   too deep, not found
.claude/skills/code-review/SKILL.md         found
```